**In Ruby, `puts message` seems like the wrong way to print Claude's answer from Bedrock. How do I get only the text?** *First week with Amazon Bedrock, so a full script would help.*

Read `message.content.first.text`. With the Anthropic Ruby SDK, the complete script for Bedrock's `bedrock-runtime` endpoint uses `Anthropic::BedrockClient`:

```ruby
require "anthropic"

client = Anthropic::BedrockClient.new

message = client.messages.create(
  model: "global.anthropic.claude-opus-4-6-v1",
  max_tokens: 256,
  messages: [{role: "user", content: "Hello, world"}]
)

puts message.content.first.text
```

Check your SDK version before running it. The model here is Claude Opus 4.6, and models numbered 4.6 or lower don't accept API version `2026-10-21` on Bedrock. The newest SDK sends that version by default, and such requests can fail with a 400. Stay on the last major version before `2026-10-21`, and pin it so a later install doesn't upgrade it.